**The Messages API call inside `ask()`**

`ask()` is the Python function in the Claude Cookbook's knowledge graph guide that sends a question, with or without serialized graph triples, to Claude. It calls `client.messages.create` from the Anthropic Python SDK with one user message holding the prompt. The model is the constant `SYNTHESIS_MODEL`, set to `claude-sonnet-5-5`. The limit `max_tokens=4096` is chosen to leave room for adaptive thinking before the answer.

```python
client = anthropic.Anthropic()
SYNTHESIS_MODEL = "claude-sonnet-5-5"

response = client.messages.create(
    model=SYNTHESIS_MODEL,
    max_tokens=4096,
    messages=[{"role": "user", "content": prompt}],
)
```